**Surely Skillfully has to fine-tune Claude for each new job simulation it builds?**

No. Avoiding that step was the first of two reasons Skillfully, a recruiting company, chose Claude. Fine-tuning means further training a model for a particular task. When Skillfully evaluated several AI solutions for its job simulation platform, the other options required extensive fine-tuning for each new simulation. According to Anthropic's case study, Claude delivered superior performance immediately. The case study also reports that with Claude, Skillfully generates a large volume of AI-powered job simulations every week without requiring complex model fine-tuning.